A distracted maintainer pressed Enter too early and ran a script without typing the path that she meant to give it. She now has two questions: what did it point to, and how does she reverse it?

She was working in anthropics/anthropic-cli, the GitHub repository for the `ant` Claude Platform CLI. The script was `./scripts/link`, which links the CLI against a different version of the Anthropic Go SDK. When it is run without any arguments, it defaults to `../anthropic-go`, so that is the path that her command used.

The contributing guide names a companion script that undoes the link:

```sh
$ ./scripts/unlink
```

To use a different local copy of the SDK, she passes its path explicitly, as in `./scripts/link ../path/to/anthropic-go`.